**Anthropic TypeScript SDK 0.121.0**

Version 0.121.0 of the Anthropic TypeScript SDK (anthropic-sdk-typescript) was released on 2026-08-26. Its helpers gained Standard Schema support, covering both structured outputs and tools. On the API side, the release introduced a thinking display mode named `updates`, which shipped as a beta, and it brought support for the Organization API endpoints. Those endpoints were reported as generally available later, in version 0.130.0 on 2026-09-30.